**Why 30 turns of computer use means about 45k image tokens**

About 45k input tokens of image history pile up by turn 30 of a computer-use run, since nearly every turn adds a screenshot of roughly 1,500 tokens. That history travels with each API call, so the developer pays for it again every time. Prompt caching and image pruning are the pair of techniques used to keep this under control in computer-use-best-practices, the quickstart in Anthropic's claude-quickstarts repository on GitHub whose README gives these figures.